`session.status_running` opens a fixed sequence of events on a normal Claude Managed Agents turn with live previews of `agent.message` enabled. The model request starts, the preview is announced, its deltas stream in, the buffered message arrives, and the request ends. The order holds for normal turns, not ones that error or are interrupted.

```
session.status_running -> span.model_request_start -> event_start -> event_delta events -> agent.message (buffered) -> span.model_request_end
```